Nadia automates code reviews with a dynamic workflow in Claude Code, and one of its agents calls a research skill. On a colleague's older installation, the research turns up in the main conversation while the agent that asked for it moves on empty-handed.

The research skill is forked: `context: fork` in its frontmatter runs it in its own subagent. When an agent in a dynamic workflow invokes a forked skill, that agent waits for the result and receives it, even when the skill doesn't set `background: false`.

Before v2.1.295, the behavior was different. When the skill ran in the background, the invoking agent didn't wait for it, and the skill's result arrived in the main conversation instead of reaching the agent. That matches the colleague's symptom. On v2.1.295 or later, Nadia's workflow agent gets the research without any change to the skill.